Some of the pages that a gardening-advice agent fetches are forum threads hundreds of replies long, and the developer wants less of each one handed to the model. His first idea is a proxy that trims pages on the way in.

A self-hosted Claude Managed Agents server can apply the cap itself. `web_tools.max_content_tokens` (`CMA_WEB_TOOLS__MAX_CONTENT_TOKENS`) sets the most tokens of one fetched page that the `web_fetch` tool returns to the model. It has no default value, so the developer chooses a number and enters it in the server's YAML settings file: `compose.config.yaml` on Docker Compose, or the `server.config` value of the Helm chart on Kubernetes. The servers must then be restarted.

The limit counts per fetched page. Setting it has a side effect: with any other `web_tools` setting present, `web_tools.enabled`, which governs `web_search` and `web_fetch`, defaults to `true` instead of `false`.